While reviewing a pull request, Olumide notices that a colleague's script for clearing add-on install rules sends a beta header. He would like to trim it, but he doesn't know whether the request will still work.

For the Remove Plugin Installation Setting endpoint of the Claude Plugins API, available to Claude Enterprise organizations only, the header `anthropic-beta: ce-plugins-2026-09-01` is accepted but not required. There is one condition: a request without it must send `anthropic-version`. The script can keep the beta header, or drop it and send the version header, as this request does:

```bash
curl https://api.anthropic.com/v1/organizations/plugins/$PLUGIN_ID/installation_settings/$TARGET \
    -X DELETE \
    -H 'anthropic-version: 2026-10-21' \
    -H "Authorization: Bearer $ANTHROPIC_API_KEY"
```

Olumide should approve the removal only if `anthropic-version` is present. The key must be an Admin API key with the `write:plugins` scope.